A team building a freight-booking agent runs its infrastructure on Amazon Bedrock. Before committing to a hosted agent runtime, the lead engineer wants two answers: is it offered there, and are conversations discarded after each run?

Claude Managed Agents is available on Amazon Bedrock in beta. It is also in beta on the Claude API, Claude Platform on AWS, and Claude Models on Google Cloud (Anthropic managed). Its beta header is `managed-agents-2026-04-01`.

Conversations are kept after a run. A Managed Agents session is a stateful resource, and its transcript persists until you delete it. Managed Agents is not eligible for zero data retention (ZDR), with one exception: self-hosted Managed Agents under Legacy ZDR. If the freight team wants the transcript of a finished booking gone, it has to delete that session.